**The registration call succeeded: what to send the customer next**

Your customer still needs something to run once `POST /v1/organizations/external_storage` has registered their bucket. A customer on Google Cloud Storage receives a Terraform file and commands. A customer on Amazon S3 receives a setup file and its commands, and the Amazon S3 setup files let you look that file over beforehand. In the Admin API flow for Enterprise Frontier Safeguards (EFS), the place to fetch either set is the Claude Console.